A freelance illustrator has received a twelve-page agreement from a publisher. He can follow most sentences, but he cannot tell which terms are out of the ordinary or what ought to be there and isn't.

With the AI Lawyer plugin for Claude, the contract-review skill addresses that gap. It reviews a contract or other legal document and reports three things: what the document says, what is unusual in it, and what is missing from it. The second and third match his two worries.

One condition applies: the skill works on documents kept in AI Lawyer, so the publisher's agreement needs to be there. The skill is meant for requests to review, check, summarize or explain such a document, so he might write, "Review the publishing agreement and explain it to me."